At an advertising agency, someone keeps a hand-typed spreadsheet that translates claude.ai project IDs into campaign titles for the monthly cost summary. It goes stale whenever a new campaign starts.

A join on API data can replace that sheet. Rows in a Usage and Cost Analytics API cost report grouped by project (beta, for Claude Enterprise organizations with access to project tags) identify the project in `claude_project_id`, inside `group`. The Claude Enterprise Analytics API supplies the other half: Get Chat Project Usage for IDs starting with `claude_proj_`, and Get Project Usage for IDs starting with `chan_`.

For each cost row, find the entry in the matching response whose `project_id` equals the row's `claude_project_id`, then take that entry's `project_name`.

The agency's code still needs a fallback, such as displaying the raw ID. Both endpoints can leave a project without a name.